# Self-hosted sandboxes in Claude Managed Agents: who does what

A self-hosted sandbox, a beta feature of Claude Managed Agents, splits an agent session between two parties. Anthropic keeps running the agent. The agent's tool calls, which would otherwise execute in an Anthropic-managed cloud sandbox, run on infrastructure that you control, and files and network egress stay there as well. A separate offering has a similar name: self-hosted Claude Managed Agents puts the entire service on your infrastructure, and the sandbox is only one part of that.

The two parties meet at an environment of type `self_hosted`, which behaves as a work queue. An environment worker, a process that you operate, serves the queue in three stages:

1. You create a session that targets the environment, and Anthropic places it on the queue as a work item.
2. The worker claims the item, then downloads the agent's skills and the session's memory stores.
3. Claude requests tool calls, and the worker executes each one locally and posts its result back.

Moving execution does not move the model. Claude runs on Anthropic's side, so tool inputs and outputs continue to flow to Managed Agents there, because the model has to receive each result before it can choose a next step. Skills and memory stores are also stored by Anthropic. What your sandbox has is a copy for the session.

The environment does not determine which model runs. You configure the model on the agent, and every Claude model available in Managed Agents is supported with self-hosted sandboxes.